No error does not always mean that thinking survived. On the Claude API, a thinking block sent to a model that can't read it is discarded without a failure, which undermines a test of whether thinking in kept turns outlasts compaction (beta header `compact-2026-09-04`). The safeguard is to pick a model that runs the prefix check, the comparison of returned thinking with its originating conversation, and to stay on it for the chat, the summary request and the request afterward. The earliest model with that check is Claude Fable 5.1 (`claude-fable-5-1`).